**Reconnect, Re-authorize, and the skipped dialog box**

**Reconnect** and **Re-authorize** are labels that a connector's button in Claude can carry, for example after a failed connection. With either label, the **Continue with Claude** dialog box of connector sign-up (beta) isn't displayed. The same goes for a server added as a custom connector, and for a person who has the connector and has finished signing in to your product. That person can remove the connector and add it again to see the dialog box.